**I only edited the note, so why is there an activity?**

*I fixed a typo in my comment on a Security posture attestation and the Compliance API Activity Feed logged `renewed`. The comment text isn't in it. Is there at least a flag for it, or for the control being manual?*

There is neither. The feed does not record comments saved with an attestation or any mark that a comment exists. It also doesn't record whether the control is automatic, manual or information-only.

You got an activity because changing a comment takes a new save, and the feed records it like any other save with the same value. That is `renewed`, with `status` equal to `previous_status`. With a `created_at` on or before October 23, 2026 (UTC), such a save can also appear as `changed`.